**Asking the tool what it can do**

Diego has just been given Claude Code at work and wonders whether it can open pull requests for him. His habit is to leave the terminal and search old forum threads.

He can ask inside the session. Claude in Claude Code answers questions about its own features and limitations, including complex subjects like MCP integration, enterprise configurations, and advanced workflows. When Diego wants the answer to come from the current documentation, he needs to ask Claude to check the Claude Code docs:

```text
check the Claude Code docs: can Claude Code create pull requests?
```

Specific questions get detailed answers, so a narrow prompt serves him well. Examples include "how does Claude Code handle permissions?", "how do I use MCP with Claude Code?" and "how do I configure Claude Code for Amazon Bedrock?"